A team that wants only tool calls and output tokens as runtime columns in its hillclimb eval report can get there with one JSON file and no custom adapter code.

```json
{ "perf_fields": [ { "id": "tool_calls" }, { "id": "out_tokens" } ] }
```

This works because the built-in adapter forwards `perf_fields` to the hillclimb/v2 `state.json` when it finds them, and it treats `metrics` the same way. The file it takes them from is `.claude/hillclimb/<flow>/_state.json`, where `<flow>` stands for the flow in question.